The Anthropic SDK takes care of rate-limit retries for Claude Managed Agents (beta) without extra code from the developer. If a Managed Agents endpoint answers `429` because a rate limit was exceeded, the SDK looks at the `retry-after` header, which gives the wait in seconds, and sends the request again automatically. In Python, an ordinary call such as this one gets that handling:

```python
sessions = client.beta.sessions.list()
```